**End time, duration, reason and shift**

Four details of a stoppage are neither Required nor Optional in the record passed from `breakdown-diagnosis` to `daily-production-report`. One is the end time, where null signals an outage still in progress rather than one of zero length. Another is the duration in minutes. A third is the plant's own reason code, kept without remapping to a canonical set, and the last is the shift, worked out from the site's shift pattern and day boundary. The claude-for-manufacturing downtime record contract names them `ended_at`, `duration_minutes`, `reason_code` and `shift`, and gives each the behavior "Degrades".